# Worked example: reading how people join and reach an organization

Suppose the Compliance API endpoint `GET /v1/compliance/organizations/{organization_id}/settings` returns these effective values for an organization:

```text
discoverability_enabled              true
invite_link_enabled                  false
join_request_auto_approval_enabled   false
directory_sync_enabled               true
ip_allowlist_enabled                 true
desktop_extension_allowlist_enabled  false
connector_domain_guard_enabled       true
email_updates_from_anthropic_enabled true
```

People can find this organization by their email domain, because `discoverability_enabled` is true, and `discoverable_domains` lists the eligible domains. They cannot join with an invite link, since `invite_link_enabled` is false. Because `join_request_auto_approval_enabled` is false, people cannot join without an admin's approval when a member invites them or when they find the organization. Directory sync (SCIM) is on, as `directory_sync_enabled` shows.

Access is limited by address. A true `ip_allowlist_enabled` means that access is restricted to the addresses in `ip_allowlist_ip_ranges`. Desktop extensions are not limited in the same way, because a false `desktop_extension_allowlist_enabled` means that members are not held to the organization's extension allowlist.

For supported connectors, `connector_domain_guard_enabled` being true means that only the enterprise's Claude accounts can connect a service by signing in to it with an email address on a verified domain. Its presence also shows that the API key is not restricted to a single organization, and the true value shows that the parent organization has a verified domain.

The last line means that the organization lets Anthropic email members about new features, tips and offers. It doesn't govern Owners and Primary Owners, account notices or event invitations, and it ignores each member's own choice to unsubscribe.